**We have an "Engineering" group made in claude.ai and another "Engineering" from our identity provider. Which one does my hook rule hit?**

Both. The `actor.groups` field in Inference hooks frames covers groups created in claude.ai as well as groups provisioned by your identity provider, and each entry gives the group's `name`, as in `{ "name": "Engineering" }`. Two groups are allowed to share a name, so a rule in your AI security server that matches `Engineering` applies to every group called that.

Renaming has the opposite effect. Names can change, and once a group is renamed, a rule written for the old name stops applying to it. Review name-based allow and deny rules when groups are added or renamed. Inference hooks are available only to Claude Enterprise organizations.